**Open problems in Cyera's Claude Cowork deployment**

Cyera, an AI security company, rolled Claude out to 1,500 employees. When its leaders Steve Klementowski (VP of AI) and Joe Tustin (Principal Technologist for Applied AI) discussed the deployment on claude.com, they named four things that remained unsolved.

**1. Context management.** Cyera places a Claude skill in every team plugin that carries shared definitions, such as what the company means by "monthly active users" or "ARR." That skill loads its context ahead of any Snowflake query. Klementowski said the method seemed to be working pretty well, though Cyera hadn't quite cracked context management in Cowork yet.

**2. Side effects of self-service analytics.** With employees analyzing data themselves, Klementowski noted a proliferation of dashboards. He added that readings of the data can be off even when the semantic layer, the documented tables Claude draws on, is a great one. He still valued results that are directionally helpful and called the effect "a very hidden velocity gain for the company."

**3. A wide range of skill.** The workforce includes reps who had never used an agentic AI tool alongside highly expert AI engineers. Klementowski asked, "how do you let AI fluent employees run while also bringing along the earlier adopters?" He expected this to stay among Cyera's biggest challenges over the next few months.

**4. Personal agents versus team agents.** Klementowski's view was that "Claude Cowork is great for being a personal agent." Tustin said more teamwork calls for different functionality, like a team agent. He often sees staff who support executives running agents that produce a lot of work, which raises the question of what happens when such a person is on vacation and their laptop isn't open any longer.